**I removed `Mail.Read` from `scope` on our local Microsoft 365 connector for Claude Desktop. So mail access is revoked now, correct?**

Not yet. Narrowing or removing the `scope` field shrinks what the connector requests at the next sign-in, but it does not narrow the tokens that the app registration can already obtain. Microsoft Entra issues tokens that carry every scope previously consented for the app, regardless of what is requested. As long as consent for `Mail.Read` remains, tokens can still carry it.

To revoke access, remove the consent itself:

1. Go to **Enterprise applications** in the Microsoft Entra admin center.
2. Open the connector's app.
3. Remove the consent under **Permissions**.

Keep the `scope` list and the consented scopes on the app registration in sync afterward.